One test settles whether a Claude chat is suitable for open sharing: would the user be willing to post its contents on the open web? If the answer is no, the chat should not be shared this way, because whoever holds the address can read the snapshot, forward it, or post it. The test applies to the public link on Claude's Free, Pro, Max, and Ultra plans, which is to be regarded as fully public.